Within Anthropic's claude-for-legal repository, the aia-generation skill of the ai-governance-legal plugin has a handoff for new vendors. When an AI impact assessment involves a vendor that is new, Claude raises this flag: "If there's no AI addendum reviewed for [vendor], run `/ai-governance-legal:vendor-ai-review` before production." The trigger therefore has two parts, a new vendor and the absence of a reviewed AI addendum for that vendor.